**Complex coding job on Opus 4.7 in Claude. Should I go straight to Max effort?**

Try Extra high (xhigh) first. For complex coding and agentic tasks on Claude Opus 4.7 or newer, it's the effort level to start with, where effort means how much thinking Claude applies to a response. Extra high gives deeper reasoning than High without the full token cost of Max. Choose Max for the most difficult, correctness-critical work, and expect longer response times when you do. At either level, be specific about your problem or question, because clear prompts help Claude use its effort and thinking time effectively.